**Status line gone on my work machine, no warning**

*My Claude Code status line script runs fine by hand and my `statusLine` setting hasn't changed, yet the bar disappeared on my company laptop with no message at all. Could my organization be blocking it?*

It could. When an organization sets `allowManagedHooksOnly` in Claude Code's managed settings, a user's custom status line disappears without warning. From then on, the only possible status line is one defined by a `statusLine` value in those same managed settings, so editing your own `~/.claude/settings.json` or the project settings won't restore it.

Ask your administrator whether `allowManagedHooksOnly` applies to you. If it does, a status line would have to be supplied through a `statusLine` value in the managed settings.